Memory store actions on Claude Platform on AWS are AWS IAM actions in the `aws-external-anthropic` namespace. These four each authorize a single route:

| Action | Route |
| --- | --- |
| `CreateMemoryStore` | `POST /v1/memory_stores` |
| `ListMemoryStores` | `GET /v1/memory_stores` |
| `ArchiveMemoryStore` | `POST /v1/memory_stores/{id}/archive` |
| `DeleteMemoryStore` | `DELETE /v1/memory_stores/{id}` |

`UpdateMemoryStore` reaches further: besides `POST /v1/memory_stores/{id}`, it authorizes creating, updating, and deleting individual memories and redacting memory versions.